**Q: Say two suppliers come out with identical scores in StockPilot. I'd guess the cheaper one gets the order. Correct?**

Correct, price is the first tie-break. The `supplier-selection` skill in Anthropic's StockPilot workshop (anthropics/cwc-workshops) ranks candidate suppliers by a weighted score of price, lead time and reliability, and it sets three tie-breaks in a fixed order:

1. Lowest `unit_price`.
2. Lowest `lead_time_days`.
3. Alphabetical `supplier_id`.

Lead time comes into play only if the tied suppliers also share a unit price. Should both price and lead time match, the supplier whose ID sorts first alphabetically wins, so `SUP-03` would be chosen over `SUP-04`.